A developer renames a file out of a sensitive folder and pushes. The status on his pull request sits waiting for a while, then asks for two approvals, although the file's new location isn't sensitive.

This is how `review-crew / people` behaves in Anthropic's pr-review-crew quickstart. The number of approvals needed comes from the crew's mark for the current head. The mark is a check run named `review-crew / mark` that records which head the crew last reviewed to the end and how many people must approve. Until the crew has marked the current head, the people check waits. The number is two whenever GitHub's own list of changed files touches a critical area, and old file names are included. The file's former name was in a critical area, so his rename needs two people.